**The Claude Tag skills repository**

A skills repository is a git repository that holds an organization's Claude Tag skills, the instruction sets that teach Claude a tool or process. The repository is set up with auto-sync, and Claude is granted write access to it. With that access, Claude can open pull requests that improve its own skills, drawing on what it learns while working in channels. A person reviews each pull request. After the merge, every channel picks up the update.